A QA engineer, Olu, is going through a long Claude Code conversation in VS Code to understand one decision. He wants to read the reasoning behind a single step without expanding everything else. At other times he wants to skim all of the reasoning at once, then hide it again.

Both are covered by a change in Claude Code 2.1.336 to the VS Code extension's new look, the interface style that the changelog distinguishes from the old look. A click on a thinking block, the part of a chat that holds Claude's thinking, now opens only that block. Ctrl+O opens or closes all of them.

Olu clicks the one block next to the step he is checking. When he needs the whole picture, he presses Ctrl+O to open every thinking block, and presses it again to close them all. The change is described for the new look.